An Enterprise admin looking for Claude add-in activity from Excel, PowerPoint, Word, or Outlook will not find it in Enterprise audit logs, and data exports leave it out too. Sessions from the Claude for Microsoft 365 add-ins are covered by a different feature, which works with the organization's existing Compliance Access Keys and needs no extra configuration once the organization has enabled it. That feature is the Compliance API.